Ruby is the house language at a climbing-gym chain, so its developer searches the Ruby SDK for a ready-made process that would run in the company's sandbox and answer a Claude agent's calls to the internal membership server. The search turns up nothing.

In Claude Managed Agents (beta), that ready-made process is `EnvironmentWorker`, which only the Python, TypeScript and Go SDKs include. The `ant` CLI worker is no substitute, since it cannot register a custom tool implementation.

Once a language is picked, the tools converted from the Model Context Protocol (MCP) server are registered beside the built-in toolset: `beta_agent_toolset_20260401()` in Python, `betaAgentToolset20260401()` in TypeScript, or `agenttoolset.BetaAgentToolset20260401()` in Go. In Python, with the converted tools in `mcp_tools`, the worker's `tools` factory is:

```python
tools=lambda env: [*beta_agent_toolset_20260401(env), *mcp_tools]
```